For client consent and disclosure of AI-assisted work, the `cold-start-interview` skill in Anthropic's `legal-clinic` plugin (anthropics/claude-for-legal) gives a law school clinic a reading list. It names ABA Formal Opinion 512 (2024), the state bar's AI guidance if any exists, and four Model Rules of Professional Conduct: 1.1 (competence), 1.4 (communication), 1.6 (confidentiality) and 5.3 (supervision of nonlawyer assistance). After that review, the clinic is to decide whether and how it discloses AI use to clients, and to document the practice.